**"Nothing was revoked", so a rate limit is always recoverable?**

*My understanding: a 429 from auth.claude.com leaves the customer's refresh token intact, full stop.*

That holds only when it answers the first request. Anthropic's Python sample for Linked billing (Claude Platform OAuth, beta) treats a `429` and a `503` refusal alike; the latter means status 503, top-level `"type": "error"`, and a `retry-after` header. On the first request it restores the original tokens and raises `httpx2.HTTPStatusError`. Your code then waits at least as long as `retry-after` says, or backs off if a `429` lacks that header, and sends again. A second request happens only after a lost first answer, which might have consumed the token, so any non-`200` status keeps the connection on hold:

```python
if response.status_code != 200:
    raise hold_error(connection_id, "The second refresh failed.")
```

`hold_error()` builds a `RefreshOnHoldError`, meaning the token must not be resent.